**Common question patterns in the Zoom plugin's Unreal reference**

The Unreal reference of the Zoom plugin for Claude (`skills/meeting-sdk/references/unreal.md` under `partner-built/zoom-plugin` in Anthropic's `knowledge-work-plugins` repository) lists three patterns of question that come up about the Unreal wrapper for the Zoom Meeting SDK:

- "Which methods are available in C++ wrapper vs Blueprint wrapper?"
- "Why does wrapper behavior differ from native platform SDK docs?"
- "How do I validate wrapper version compatibility with Unreal Engine version?"

These cover method availability, behavioral differences and version matching, in that order.